**How to gather a pay period's inputs from Gusto with payroll-prep**

These steps follow the instructions that the payroll-prep skill, in Anthropic's small-business plugin, gives Claude when Gusto is the connected payroll source.

1. **Fix the period.** Confirm the start date, end date, pay date and roster, including mid-period hires, terminations and people on leave. A wrong period duplicates or skips a week of someone's pay, which is easy to do when the period straddles a month end.
2. **Ask what stands in the way.** Call `list_payroll_blockers` before building anything. Put each blocker into plain English: what it means, who fixes it and where. A blocker is a routing signal, not a failure. The run is still built and validated, and the deliverable becomes a run sheet with the blocker list attached.
3. **Pull hours.** Call `list_time_records` and read its `source` field first. `native` gives shifts with clock-in, clock-out and breaks. `third_party` gives timesheets from the company's time-tracking partner, and `get_time_sheet` returns per-day line items for any of them, though it refuses native shift ids. `none` means Gusto holds no hours, so a spreadsheet supplies them.
4. **Pull leave and balances.** Call `list_time_off_requests` with `status: approved`. Approved days are paid as PTO or sick, never as worked, and a pending request is a flag rather than a paid day. `get_time_off_balances` supplies the balances.
5. **Pull rates.** Rates and classifications come from `list_employees` with each person's compensations, never from a timesheet.
6. **Prove the data arrived.** Check that `list_employees` and `list_pay_schedules` return rows, since a green connection badge proves nothing about the data. If the company reports a headcount while either list is empty, or the blockers call errors, stop staging, say so in one line and offer the spreadsheet path.